Reviewing a teammate's pull request at a bike-share operator, a data engineer spots this line in the Claude Code usage pipeline:

```python
records = [r for r in response["data"] if r["customer_type"] == "api"]
```

The author's reasoning was that the other rows must come from outside the company's Console organization.

That reading is mistaken. In the Claude Code Analytics API, `customer_type` is the type of customer account and takes one of two values, `api` or `subscription`. Both values label usage that was authenticated against your Claude Console organization, so the filter discards activity that belongs in the organization's totals.

Removing the filter and keeping `customer_type` as a column preserves the breakdown. Usage by people who sign in with a Claude subscription plan is attributed to their claude.ai organization and is not returned by this API.